**Questions and answers: the MSCI Connector beyond its index tools**

*Where is the MSCI Connector listed?*
It appears in the Claude marketplace at claude.com/marketplace/plugins/msci, under the tagline "Data you can build on". It can be added to Claude from that page through the "Add to Claude" link.

*Is the connector only about indexes?*
No. MSCI says that the connector spans portfolio risk, sustainability, climate and private assets research as well as index research. The company describes the data and analytics as proprietary and the access as entitlement-based.

*Which tools carry the `pa` and `pci` labels?*
A single tool, `get_pa_help`, has `pa` in its name. The `pci` label appears in three: `get_pci_user_profiles`, `get_pci_analysis_context` and `get_pci_measure_detail`.

*What are the `tpm` tools called?*
There are three of them, and each begins with `get`. They are `get_tpm_logins`, `get_tpm_context` and `get_tpm_transparency_analysis`.

*How many tools have `rai` in their names?*
Four do, which makes `rai` the largest group outside the index tools. The names are `get_rai_catalog`, `get_rai_metadata`, `get_rai_results` and `get_rai_reference_docs`.

*Which tools belong to the `at` group?*
The group has three members. Two refer to a server, `get_at_server_info` and `get_at_server_auth`, and the third is `read_at_instruction_guidance`.

*Do any names overlap across these groups?*
The word "context" ends both `get_pci_analysis_context` and `get_tpm_context`. The word "analysis" occurs in `get_pci_analysis_context` and again in `get_tpm_transparency_analysis`.